The `google-ads-experiments` skill ships with Google Ads Optimizer, a Claude marketplace plugin made by Automations.app. It can be used at either end of a Google Ads experiment, to design one or to interpret one. The skill's coverage includes the test split, the decision threshold, guardrails and conversion lag.